**With fallback on, will my client see a second connection when the model changes?**

I relay one Claude stream to one browser tab and would like to keep that design.

**Answer:** Your design holds. When a safety classifier refuses a streaming response and fallback continues on another model, the second model's events are added to the stream you already have open. That is true for server-side fallback, where the Claude API does the retry, and for client-side fallback, where the SDK does it.

Claude Haiku 5.5 is the exception to plan for. Server-side fallback isn't available on that model, and client-side fallback retries only some of its in-stream refusals, so your handler should still deal with a stream that ends with `stop_reason` `"refusal"`.